An engineering manager at a delivery startup plans to add a birthday field to customer profiles and to keep order logs longer than before. The company's published policy names neither birthdays nor the longer period, and he asks legal whether that matters.

Both changes match common conflicts listed in the use-case-triage skill of the privacy-legal plugin, part of Anthropic's claude-for-legal repository on GitHub. The first conflict arises when the policy says "we collect X, Y, Z" and the activity collects W. The skill gives two remedies: update the policy before launch, or stop collecting W. The second arises when the policy states retention limits and the activity keeps data longer than those limits.

Running `/privacy-legal:use-case-triage` with a description of the change has Claude compare it with the commitments recorded in the plugin's configuration. A direct conflict of either kind is classified STOP.